To limit how much the advisor model writes during a consultation through the Claude API's beta advisor tool, executor-level limits are the wrong controls. A task budget on the executor (the model doing the work) is not drawn down by advisor tokens, and the request's top-level `max_tokens` covers executor output alone. On the Messages API, the control that works is `max_tokens` set on the advisor tool's own definition in `tools`. Managed Agents offers no `max_tokens` option for its advisor.